# Worked example: one long Claude Code task in a background session

Priya is refactoring a service with Claude Code inside a worktree, a separate working copy of her repository. Her session uses `/loop`, and she wants it to continue as a background session.

Her first attempt fails with `Can't move to the background. This session isn't fully saved to disk`. She runs `/export` to hold on to a copy of the conversation, then repairs the transcript writes that were failing. Next she runs `/compact` to store a summary of the conversation, and she moves the session to the background.

Later she opens the session from a different folder and reads `No LLM gateway: opened from another folder · respawn from <folder>`. Her shell has an LLM gateway set, but Claude Code doesn't pass a shell's gateway to a background session opened from another folder. The longer wording of the same problem is `No LLM gateway: a gateway set in your shell isn't passed to a session opened from another folder`. She respawns from the folder that the message names.

That afternoon the session hangs and shows `Session isn't responding`. The related message is `Press enter again to restart this session — it isn't responding`, so Priya hits Enter once more and the session restarts. Claude Code then prints `This session restarted <time> after its next /loop wakeup was due, so that wakeup will not fire`. Because the restart came after the due time, she counts that `/loop` wakeup as skipped.

When she finishes, Claude Code reports `Worktree kept: a <kind> is still running`. She wants to leave at once, so she asks Claude to exit the worktree without removing it. The same request works for `Worktree kept: teammates that started there` and `Worktree kept: this session doesn't own it`.